On a smartwatch app for commuters, Claude Sonnet 5.6 condenses rail disruption notices through the Claude API. The prompt says only "Keep it short," and the developer keeps appending new rules whenever a summary cuts the wrong detail.

Adding the motivation behind the instruction fits this problem. Telling Claude why a behavior matters gives it more information about the developer's goals and helps it deliver more targeted responses. The developer rewrites the line:

```text
Commuters glance at this summary on a small watch screen while walking to the platform, so keep it short and lead with the affected line and the delay.
```

Claude can generalize from an explanation like this one, so the stated reason can also inform notices that no rule anticipated. The technique applies to current Claude models, including Claude 4.6 and later models and Claude Haiku 4.5.